Building a targeted list is handled by `prospect`, finding similar companies or contacts by `lookalike-prospect`, and looking up one person by `enrich-contact`. Writing a positioning brief falls to `outreach-research`, drafting messages to `outreach-sequence`, and storing results to `save-or-export`. These six components are what the Claude marketplace shows as included in the Lusha plugin, which connects Claude to Lusha's B2B data.